A lawyer deciding which citations to check first in a subpoena triage memo from Anthropic's claude-for-legal litigation-legal plugin should start with those marked `verify`, which the memo template says carry higher fabrication risk. An example is `[web search — verify]`, in contrast with a label such as `[Westlaw]`. These labels, which record each citation's origin, are the source tags used by the subpoena-triage skill.